**Where to use Claude's syllabus-planning workflow**

Claude's syllabus-planning workflow, in which it draws a dependency graph of course topics inside the chat, can be tried on web or desktop at claude.ai. The steps are short: attach the syllabus, ask which topics depend on which, and look at where the order leaves room to rearrange. A course whose middle weeks keep moving around makes a good first candidate.